**Worked Example: One Project Lead, Two Claude and Slack Integrations**

This hypothetical follows a project lead who has both of Anthropic's Slack integrations set up: the Slack connector, which links Slack to the Claude apps, and Claude in Slack, the app that runs inside the workspace.

*Morning.* A review meeting is coming up. In the Claude app, the lead asks for a briefing. Through the connector, Claude searches the workspace's channels, direct messages and shared files for context and assembles recent updates and key decisions. Meeting preparation is one of four connector uses that Anthropic lists. The others are project coordination (collecting status updates, spotting blockers and summarizing progress across channels), onboarding support for new team members (drawing on channel history, shared documents and related email threads), and turning team discussions into documentation.

*Midday.* Back in Slack, a channel is busy and the lead wants a quick answer without breaking into it. A click on the Claude icon in Slack's AI assistant header, available from any channel, opens the AI assistant panel, and the ongoing conversation is left undisturbed.

*Afternoon.* A colleague asks a question in a public thread. The lead mentions @Claude, which adds Claude to the thread, and Claude drafts a reply from the conversation context. Because the thread is public, the draft appears privately first. The lead can review it, edit it or have Claude regenerate it, and shares it with the team only after that.